# Abstraction and the Software Engineer's Role

Anthropic's 2026 Agentic Coding Trends Report places AI coding agents in a long history of abstraction. An abstraction layer lets a person instruct a computer without handling lower-level detail. The report traces a sequence from machine code to assembly, then to C, then to modern high-level languages, and says each layer "reduced the gap between human thought and machine execution." Conversation between human and machine is, in the report's account, the most recent step. It ranks the present change in how people interact with computers among the most significant since the graphical user interface.

From this history the report draws a prediction that it labels "evolution of abstraction." Most of the tactical work of writing, debugging and maintaining code is forecast to shift to AI. Engineers, meanwhile, concentrate on higher-level work such as architecture, system design and strategic decisions about what to build.

The job changes accordingly, in a move the report calls "from implementer to orchestrator." Building software once meant mainly writing code, although the report notes that engineering roles always involved many other skills. In the predicted arrangement, the primary human role is to orchestrate the AI agents that write the code, evaluate what they produce, give strategic direction, and make sure that the system solves the right problems for the right stakeholders.

For 2026, the report forecasts that the value of an engineer's contributions moves to four areas: system architecture design, agent coordination, quality evaluation and strategic problem decomposition. An engineer who masters orchestration, it says, can shepherd several features through development simultaneously, applying judgment across a wider scope than individual implementation previously allowed.